# Decision guide: when may a skill read another matter's files?

This guide covers the matter-workspace skill of the AI Governance plugin (`ai-governance-legal`) in Anthropic's claude-for-legal repository. Each client matter lives in its own folder under `matters/`, and the practice-level CLAUDE.md carries a flag named `Cross-matter context:` that governs reading between folders.

**1. Is `Cross-matter context:` set to `off`?** That is the default. The skill states that a skill working in matter A then never reads files in `matters/B/` for any other matter B. It calls this "the confidentiality guarantee the setting exists to provide."

**2. Is the flag `on`, with no request from the user for a cross-matter view?** The default is still to load only the active matter.

**3. Is the flag `on`, and has the user explicitly asked?** Only in this case may a skill read files across matter folders. The skill's sample request is "compare our position on liability caps across the last five vendor matters".

**4. Is the matter marked heightened or clean-team?** Those are two of the three confidentiality levels, alongside standard. For such a matter, the "Notes on confidentiality" section of its `matter.md` is the place to record why it has that level, who may see the matter files, and whether cross-matter context is permissible even if it is globally on.

**What the skill leaves to others.** The matter-workspace skill does not decide whether cross-matter reading is appropriate; it reads the flag and obeys it. It does not auto-route outputs either. It tells the substantive skill, the one doing the legal work, which folder is active, and that skill decides where to write.